When a grouping dimension has more than 100 distinct values, a bucket in the legacy Claude Enterprise cost report is not exhaustive. Only the top 100 groups get a row, and nothing collects the rest into a remainder. Omitting `group_by[]` produces a single combined row per bucket instead, while a bucket with no data has no rows at all. The array that follows these rules is `results`, found in every time bucket from `GET /v1/organizations/analytics/cost_report` (Claude Enterprise plan, `read:analytics` API key).